**Where an agent's seconds go**

An agent built on the Claude API spends its time in three places. It waits for each model call to begin responding, and that wait (time to first token, TTFT) repeats with every call. It then waits for every output token to be written, which takes the token count divided by output tokens per second (OTPS). The remainder passes outside the model, on the client or server side, in tool lookups or network hops, for example. Adding calls × TTFT, output tokens ÷ OTPS and that extra latency approximates the seconds per task, which the Claude Cookbook calls time to last token, or TTLT.